The founder of a small web3 studio asks a simple question on a Monday call: what do we hold right now, and where is it? His finance lead wants a spreadsheet that agrees with what appears on screen in TRES Finance, the company's blockchain accounting product. The Asset Balances report is the one to export, since the TRES Finance Report Catalog names it the source of truth for current balances and says it matches the Assets UI.

The report's API type is `RAW_BALANCES`. It has six tabs: By Asset, By Wallet, By Platform, By Position, Cost Basis and raw_data. Five of them are pivot tabs that slice the data from different angles, so By Asset shows what the studio holds while By Wallet and By Platform show where it sits.